**Decision guide: which Zoom transcription path fits?**

The questions below draw on the Scribe troubleshooting guide in the partner-built Zoom plugin of the anthropics/knowledge-work-plugins repository.

**Is the media live in a meeting, or stored in a file?** Live meeting media goes to `rtms`, and file/storage transcription goes to `scribe` (Zoom AI Services Scribe). Trying Scribe on live in-meeting media, or RTMS on an offline archive, signals that the wrong product was chosen.

**Is the file small and interactive?** Scribe's fast mode, which processes synchronously, suits it. The guide gives the current fast-mode API limits as `100 MB` per file and `2 hours` of duration. A hosted UI should wrap fast mode in an async request/polling flow so the browser is not held open for the entire upstream response.

**Is the upload large or the media long?** Batch mode is advised where waiting synchronously through the web UI is brittle. It has its own failure: a job may be accepted and produce no outputs. Likely causes are an S3 URI/auth mismatch, expired STS credentials, an output layout/URI mismatch, or an unreachable webhook endpoint when callbacks are relied on. The places to check are the `/jobs/{jobId}` summary, `/jobs/{jobId}/files` and cloud storage permissions.

**Is the audio sent in chunks from a browser microphone?** One long `MediaRecorder.start(timeslice)` session should not be relied on for standalone chunk uploads. Later timeslice blobs are likely to be partial WebM/Opus clusters without fresh container headers, so chunk 1 transcribes normally and chunk 2 onward comes back empty or much weaker while auth and request flow look healthy. The guide treats this as a file-container problem first, not a Scribe-language-model problem. Its preferred fix rotates the recorder: start it, record one chunk window, stop it, upload that blob, and start a new recorder.